**Default MCP description limits in Claude Code**

Claude Code's description limits truncate long text from Model Context Protocol (MCP) servers. By default, server instructions and the description of a tool that loads upfront are cut at 4,096 characters (2,048 before v2.1.296). The description of a tool that Claude loads through tool search, the feature that defers tool definitions until needed, is cut at 16,384 characters. Claude sees nothing after the cut, so write concisely and place critical details near the start.